Worried about a runaway bill, the developer of a podcast transcript summarizer keeps a spreadsheet that adds up estimated Claude API costs every evening. She wonders whether anything on the platform side bounds a month's total.

Something does. Limits on the Claude API come in usage tiers, and her organization sits on one automatically. Every tier includes spend limits, and a spend limit is the maximum monthly cost for API usage. It is measured in money per month, which sets it apart from rate limits, the tier's per-minute caps on requests and tokens.

She can compare her spreadsheet's projection with the actual figure at https://platform.claude.com/spending/spend-limits in the Claude Console. If a season of new shows would push the summarizer past that monthly maximum, she can request higher limits ahead of time.